**Showing a reviewer what Claude is about to type (Python)**

A person approving keyboard input should see both the tool and its arguments. With the beta computer toolset in Claude's Python SDK, you write a function returning `bool`, build the prompt in it, and return your own `ask_user()` result. The early `return True` waves through every unlisted tool, future additions too. Here `shown()` is your helper for displaying the input and `MyDesktop` is your driver class.

```python
from anthropic.tools.computer import BetaComputerConfirmContext

KEYBOARD = {"type", "key", "hold_key"}
ASK_FIRST = KEYBOARD

def confirm(context: BetaComputerConfirmContext) -> bool:
    if context.member not in ASK_FIRST:
        return True
    return ask_user(f"{context.member}: {shown(context.input.to_dict())}")

desktop = MyDesktop(display, confirm=confirm)
```

The argument carrying those details is a `BetaComputerConfirmContext`.